"More demos under a $50 cost-per-lead" is the kind of goal that can be turned into well-structured ad campaigns by describing it in conversation, with no dashboard work involved. That example appears in the Claude marketplace listing for the Adspirer Ads & Performance Marketing Agent plugin, which sums up the approach as "Create campaigns through conversation, not dashboards."